Understanding the file system structure, or reaching particular locations that the client is permitted to read from, is the typical reason a Model Context Protocol (MCP) server asks its client for roots. A root is a directory or file, identified by a URI, that the server can operate on. The server-to-client request for this purpose is `roots/list`, and it carries a deprecation as of protocol version 2026-07-28.